**Before running the Zoom Video SDK example on Linux, I'm supposed to make a log folder myself, at `~/.zoom/logs`. Correct?**

That's correct. The Session Join Pattern guide for Linux, which belongs to the partner-built Zoom plugin in Anthropic's knowledge-work-plugins repository, lists creating a log directory among its prerequisites for the Zoom Video SDK. The command is:

```bash
mkdir -p ~/.zoom/logs
```

It is the last of the guide's prerequisite commands, coming after the system dependencies installed with `apt` and the headless Linux setup. The path differs from the one in the headless step: the log directory sits under `~/.zoom`, whereas the headless configuration file is `~/.config/zoomus.conf`.